**Missing `thinking` block: four causes in order of likelihood (Claude API)**

A `thinking` block is the content block that carries Claude's reasoning, and a response may not contain one. Check these causes from the top, the most likely first:

1. Adaptive thinking skipped a request that Claude could answer directly.
2. The model keeps thinking off until the request sets `thinking`.
3. `tool_choice` forced a tool call, using `any` or a named tool.
4. The thinking setting changed during a tool loop, which can drop thinking with no error.